# Ad-hoc data questions in Claude Cowork and the Data plugin

An ad-hoc data question is a one-off request from someone in the business, such as a stakeholder asking why a margin fell this quarter. Claude Cowork can take a question like that from start to finish. It writes the SQL, runs the query against the data warehouse, explains in plain English what is driving the number, and produces a chart spec that can be added to a dashboard. The analyst ends up with the query, the chart and the written answer.

The Data plugin for Claude Cowork offers a starting point for this work. It bundles skills for SQL generation, table profiling, dashboard specs and metric narratives, and they come already structured to read a data model and write queries against it. Two of its skills are `/write-query` and `/explore-data`.

**`/write-query`** reads the warehouse model, writes the SQL and answers the business question. It suits the case where a stakeholder has asked something specific and the analyst owes a reply.

**`/explore-data`** profiles a table and summarizes what is in it. It describes the contents of the table, which is a different job from answering a stakeholder's question.

Nobody has to install the plugin before answering a data question in Cowork. In some organizations an admin manages plugins, and the Data plugin may not be available yet. An analyst in that position can skip the plugin step and type an ordinary prompt that asks for the SQL, the explanation and the chart spec. That prompt works without the plugin.